A task with a clear, measurable signal lets an agent iterate on its own, since the metric shows whether each change is progress or regression. Nuro applies this in two ways described by Anthropic on August 7, 2026. One team reduces a particular binary's memory footprint. The other, Kai Zhou's, leaves research agents working after hours on the evaluation metrics of Nuro's autonomous-driving stack: examining flagged false negatives, drafting a proposal, running experiments and repeating. What keeps these agents going without approval prompts is Claude Code's auto mode, whose classifier screens each action.